**Letting the Agent SDK pick its own Claude Code CLI**

The Claude Agent SDK can locate a Claude Code CLI without being given a path, and its first preference is the bundled copy. That behavior offers a simple way out when a hand-configured path exists but fails to launch, provided the application has no real need for that path. Drop the setting and let the SDK do the search. In Python the setting to remove is `cli_path`, and in TypeScript it is `pathToClaudeCodeExecutable`.

```python
options = ClaudeAgentOptions()  # cli_path left out
```